Two co-founders of an event-ticketing startup disagree about how to reach Claude. One wants to call Anthropic directly. The other points out that their hosting bill already goes to Google Cloud and would like a single invoice.

Both routes exist. Claude is available through the first-party Claude API at `https://api.anthropic.com` and through cloud platforms on AWS, Google Cloud and Microsoft Azure. Four things guide the choice: infrastructure, feature availability, compliance requirements and pricing preferences.

The first-party Claude API gives direct access to the latest models and features, with Anthropic billing and support. Cloud platform APIs integrate with the provider's billing and IAM, but feature availability varies by platform, and requests use that platform's own credentials. The founders should list the features they need, check them against the platform they are considering, and weigh the result against consolidated cloud billing.